A program manager at a benefits agency watches caseworkers spend their mornings assembling files before they can review a single claim. The agency already runs on AWS, and he wonders whether an agent could take on the preparation.

Anthropic says that Claude Managed Agents for Amazon Bedrock, announced in public preview, can serve any industry, but that public sector teams in particular will find it effective at putting agents to work. It gives three example tasks: preparing benefits cases for staff review, document processing, and IT modernization.

The first example fits his problem, with the agent preparing a case and staff reviewing it. According to Anthropic, such work happens under the AWS security controls that these teams already run. The service lets Amazon Bedrock customers build autonomous agents, with the infrastructure and data processing managed by AWS.